`/brand-review` is one of the skills in the Marketing plugin for Claude Cowork, a plugin that holds skills for content and campaign work. Its job is to review content against three of a brand's standards: the brand voice, the style guide, and the messaging pillars. Drafting and campaign briefs belong to other skills in the plugin, `/draft-content` and `/campaign-plan`.